**Is an extra API request needed just to close a running call?**

*On shutdown, my service ends its running async tool calls on the Claude Messages API. Must I send a request so the API registers the `failed` results?*

If you've stopped working on the conversation, no request is needed. Store the `failed` `tool_result` in `messages`, and it takes effect whenever you next send that conversation. This works because the API learns a call's state only from the conversation it receives.

The other case is a conversation that carries on while you end a single call, such as one test run that you stopped. There, include the `failed` result in your next request. In both cases, stopping the underlying work is up to your own code.